Scopes on an Enterprise Admin API key define what the key allows in a Claude Enterprise organization, and they are selected when the key is created in claude.ai. You can't add a scope to the key later. For that reason the creation procedure begins with choosing scopes: write down every scope your program needs, then open the API settings page and create the key with that full list.